**Q: What does the litigation-legal interview do when a template heading only makes sense for corporate counsel and the user isn't one?**

Claude has two options under the cold-start-interview skill in the litigation-legal plugin (anthropics/claude-for-legal). If a section of the practice-profile template uses in-house-only vocabulary, such as "ASC 450 reserves" or "board / audit committee memo", and the user's role is `solo` or `firm-associate`, Claude can omit that section. Alternatively, it can translate the vocabulary into the matching solo or firm-associate concept; for a solo lawyer, "board memo" becomes "client update letter." One limit is firm: accounting-standard language must not be carried into a solo profile.